**`session_actor` in `created_by`**

A `session_actor` in the `created_by` field of a memory version (Claude API, beta) is an agent that wrote through the memory store's mounted filesystem at `/mnt/memory/`. The version does not record the API key that created the session. As a result, `created_by` shows who made the change, not who is ultimately responsible for it. Retrieving the session by its `session_id` gives further provenance.

```json
{
  "created_by": {
    "session_id": "sesn_011CZkZAtmR3yMPDzynEDxu7",
    "type": "session_actor"
  }
}
```